Providers can refer to a model by their own aliases, so usage reporting needs a stable way to identify it. In the Claude Agent SDK for Python, version 0.2.126 addressed this with the fields `canonicalModel` and `provider`, both optional. They belonged to a new TypedDict, modeled on the TypeScript SDK's shape and named `ModelUsage`. The same release used it to replace the loose `dict[str, Any]` annotation on `ResultMessage.model_usage` with `dict[str, ModelUsage]`.

```python
def canonical_name(usage: ModelUsage):
    return usage.get("canonicalModel")  # optional, may be absent
```